**Can Claude's Similarweb plugin go below the whole-site level, to things like subdomains, folders or individual pages?**

The tool list of the Similarweb plugin for Claude includes four tools named for site content and pages. Two begin with `get-website-content-`, and two begin with `get-pages-`:

- `get-website-content-subdomains-agg`
- `get-website-content-technologies-agg`
- `get-pages-leading-folders-agg`
- `get-pages-popular-pages-agg`

By their names, these address a website's subdomains, its technologies, its leading folders, and its popular pages. Note the spelling if you are matching names exactly: the two content tools use the singular "website", whereas many other tools in the Claude marketplace listing, such as `get-websites-website-rank`, start with the plural `get-websites-`.